A trainee advisor finds a manager's Fund V on one platform and its Fund VI on another, and she can't tell a mix-up from two holdings.

The alts-brief skill in Anthropic's Claude for Financial Advisors plugin calls this pair unresolved. The label also covers Class A beside Class I or no class, a legal suffix only one carries, and a position given only as an identifier that no source ties to a name. Both rows stay and both count, and the brief's "For the advisor" section asks whether they are the same fund. Every affected total and flag names the pair and says what it would be if they are one fund, since counting one fund twice without saying so overstates the book. Where their figures differ at one as-of date, the brief says they would then be a conflict and also asks which figure is right.